Every dawn, a surf-forecast service emails paying members a Claude-written conditions report. Nothing the company sells lets outsiders prompt the model for open-ended responses, so it has no promptable offering. Its developer wants the reports written by a supported Covered Model (a model that requires data retention) under the company's existing Legacy zero data retention (Legacy ZDR) on Claude Platform.

Members are outside the company, so the product is **Customer use** and the data retention exemption doesn't apply. Two routes are open:

- Accept separate terms, which the Verification Portal offers after the Enterprise Frontier Safeguards (beta) application is approved and an organization is set to **Customer use**.
- Ask the account team or Anthropic support for the same access without the terms.

The second is closed to companies that have a promptable offering. He should choose before Finish setup, because he can't undo **Customer use** himself.